**Q: Some of my `platform_federation_issuer_created` compliance events have a `jwks_url` and others don't. Is data going missing?**

Nothing is missing. In this activity, which the Claude API's `GET /v1/compliance/activities` returns when an OIDC federation issuer is created, two optional fields depend on `jwks_source`, the field that says how the issuer's token-signing keys are obtained.

`jwks_url` appears only when `jwks_source` is "explicit_url". It contains the fixed URL at which the issuer publishes its token-signing keys.

`discovery_base` appears only when `jwks_source` is "discovery". It holds the base URL for the OIDC discovery document if a custom base was registered.

An issuer created with "inline" keys therefore has neither field. Check `jwks_source` first, then read the field that belongs to that mode.